The `BucketName` output matters when Enterprise Frontier Safeguards (beta) **Test setup** reports "Anthropic could not assume the verify role" after you edited `RoleDigest` in the **Connect storage** dialog's CloudFormation command. Open the stack whose deploy succeeded. If its **Created time** is older than your first deploy for this Amazon S3 bucket, read `BucketName` on the **Outputs** tab. Another bucket's name means you leave the stack alone and run the dialog's command for this bucket. This bucket's name means your deploy changed another bucket's stack: run nothing more, and contact your Anthropic account team at once.